Once your storage test passes, the Claude Console stops showing the file and commands that created your AWS resources. Anyone setting up an Amazon S3 bucket for customer-owned storage under Enterprise Frontier Safeguards, which is in beta, should therefore save both before **Test setup** succeeds. To find them, enter the bucket's details in the **Connect storage** dialog and stop when you reach the step named **Create in AWS**.